**The team already reads transcripts in a notebook**

When an engineer inspects a Claude app's prompts and transcripts in the same notebook every day, proposed eval cases belong in that notebook too. The same holds for someone with an established viewer or a markdown convention of their own. Presentation serves one aim, which is getting the person who approves the inputs to read them. The guideline for an eval's input review is therefore to match the reviewer's workflow, and to use the default markdown file when no such habit exists.